**Start and finish of a client loop for dynamic workflows**

Order matters at the start: the stream is opened, and only afterwards is the task text sent. At the finish, a Claude Managed Agents (beta) client has two exits. One is a terminated session. The other requires an idle whose stop reason is `end_turn` together with an empty set of open workflow runs. In the Python SDK, where `open_runs` holds the IDs of runs not yet ended, the exits are the `session.status_idle` and `session.status_terminated` branches:

```python
for event in stream:
    match event.type:
        case "session.status_idle":
            if not open_runs and event.stop_reason.type == "end_turn":
                break
        case "session.status_terminated":
            break
```